"Where did that come from?" is the question Hannah, an operations lead at a logistics firm, asks whenever someone posts a confident claim in Slack. She once rescheduled deliveries on a coworker's recollection of a rule that turned out to be wrong, and now she wants something she can open and read herself.

Claude Tag, which answers `@Claude` messages in Slack, suits that habit. When it answers a question from connected docs or from the channel's history, the result is always an answer together with the source it came from. Hannah posts her question in the channel where it arose, reads the reply in the thread, and opens what Claude read to confirm it. Docs in Google Drive, Notion or Confluence are searchable only when the channel has that connection.